Adaptive thinking is always on for three models on Claude Platform: Claude Opus 5.6 (`claude-opus-5-6`), Claude Fable 5.2 (`claude-fable-5-2`), and Claude Mythos 5.2 (`claude-mythos-5-2`). These are the three models suited to the capability-first approach, in which a developer starts with a highly capable model and optimizes for efficiency afterward.